A freelance translator named Tomasz has heard that the separate workspaces he keeps in Claude for different books can now send questions to one another. Before he reorganizes his week around that, he wants to know whether his subscription includes it and how settled it is.

The feature is messaging between projects, which lets one Claude project message the user's other projects. According to Anthropic's Claude changelog entry of December 22, 2026, it is available on the Pro, Max, and Ultra plans in the Claude apps, and the listed account type is Individual. Tomasz should therefore check that his individual account is on one of those three plans. The feature is in beta, and Anthropic states that it may change during the beta, so the way it works for him now is not guaranteed to stay the same.